What Claude sees in a computer use screenshot, and what its mouse and keyboard actions control, is a desktop rendered by a virtual X11 display server, which uses Xvfb. Claude also needs a consistent graphical interface, so the sandbox runs a lightweight Linux UI whose windows are managed by Mutter and whose panel is Tint2. Tasks get done in Linux programs that come already installed, among them file managers, text editors, LibreOffice and Firefox.